`organization_id` tells the Compliance API whose Access Transparency transparency log to serve when the caller holds a parent-organization key. The transparency log, in beta, is Anthropic's append-only, signed record of an organization's Access Transparency events, and any enrolled child organization's log can be selected with this parameter. A generic C2SP tlog-tiles client, the kind that fetches hash tiles and computes proofs locally, needs a thin wrapper that adds `organization_id` for a parent-organization key, along with the `x-api-key` and `anthropic-version` headers.